The Meltwater MCP server's unified retrieval tools are the three whose names open with `unified_retrieval_`. Its Claude marketplace listing gives them as follows:

```
unified_retrieval_document_retrieval_tool
unified_retrieval_query_gen_tool
unified_retrieval_statistics_retrieval_tool
```

Each name also ends in `_tool`. They are three of the ten tools on the server, which requires an active Meltwater subscription.